**I assumed every Zoom scope for past meetings comes in a `:master` version. Is that right?**

No, only one of the four does. According to the granular OAuth scopes reference in the partner-built Zoom plugin for Claude, the past-meeting endpoints take these scopes:

- Get past meeting details: `meeting:read:past_meeting`
- Get past meeting participants: `meeting:read:list_past_participants`
- List past meetings' Q&A: `meeting:read:past_qa`
- List past meeting instances: `meeting:read:list_past_instances`

Every one of them has a form ending in `:admin`. The `:master` suffix, though, is listed only for past meeting instances, as `meeting:read:list_past_instances:master`. The scopes for details, participants and Q&A appear in just the plain and `:admin` forms.